Samuel's recipe-lookup function finds the right MongoDB documents, yet his program fails at the moment it converts them to JSON for the agent. He has started deleting a field from each document in a loop.

The culprit is `_id`. A raw MongoDB ObjectId is not JSON-serializable, and a host-side custom tool for Claude Managed Agents, meaning one that runs in the application's own process, returns its result as JSON text in a `user.custom_tool_result` event. The cleaner fix is to project the field out in the `pymongo` query with `{"_id": 0}`. In this Python handler, `notes` is a `pymongo` collection:

```python
def run_find_notes(args: dict) -> dict:
    flt = {"tag": args["tag"]} if args.get("tag") else {}
    return {"notes": list(notes.find(flt, {"_id": 0}))}
```

The returned dict can then pass through `json.dumps` and go out with the beta call `client.beta.sessions.events.send`.